Healthcare compliance coverage for Claude Code comes through either of two setups: the HIPAA configuration, or Zero Data Retention (ZDR) turned on for the organization in question. Not every organization can get ZDR, so the choice rests on what is available to that organization. In both setups, the agreement being extended to Claude Code is the Business Associate Agreement (BAA), which the customer must have executed with Anthropic.